**Answer the call, not the script**

A result belongs to the individual tool call that asked for it, not to the code run that issued the call. A paused programmatic tool calling response from the Claude API (code execution version `code_execution_20260120` or later) shows both: the `server_tool_use` block `srvtoolu_abc123` ran the code, while the `tool_use` block `toolu_def456` requested data from your tool. Your reply cites the second:

```json
{
  "type": "tool_result",
  "tool_use_id": "toolu_def456",
  "content": "[{\"customer_id\": \"C1\", \"revenue\": 45000}, {\"customer_id\": \"C2\", \"revenue\": 38000}, ...]"
}
```

The field that carries this reference is `tool_use_id`.